**Will the cheaper setup keep diners waiting?**

A restaurant chain's kitchen tool calls the Claude API to rescale recipes while staff wait at a tablet, and a validator checks the quantities. The developer is weighing two ways to spend less and needs to know what each does to response time.

The first is lowering effort through `output_config.effort`, on models that expose it. Lower effort is also faster, so cost and wait time move in the same direction, at a possible cost in quality that the eval has to measure.

The second is running everything at a low setting and re-running only the failures at a higher one. That saves money compared with running everything high, but it doubles wall-clock time on each task that fails its first attempt. Because both spend and speed matter here, the developer should report seconds beside dollars for each option.